`add_tools()` makes a function tool (a Python function decorated with `@beta_tool`) callable from the request that carries its definition. This applies to the Anthropic Python SDK tool runner with the `inline-tools-2026-09-15` beta. When a tool of the same name is already there, the new function replaces it straight away. As a result, a call the model has already made in the message you are handling runs the new function, not the one it replaced.